A climbing-gym chain lets its managers query a private class-roster server from claude.ai. A partner yoga studio, which has a separate claude.ai organization, asks for the connector URL so that its coordinators can check room availability too.

Sharing the URL won't help. The connection is an MCP tunnel in Claude Enterprise, the feature that adds a private Model Context Protocol (MCP) server as a custom connector, and a tunnel serves only the organization that created it. The studio's organization is not served by the gym's tunnel.

The gym's developer should not read that boundary as a login check. The tunnel does not authenticate callers, so the restriction to one organization is no substitute for authentication on the roster server. The MCP server should still require it with OAuth.